**Claude Java SDK, structured outputs: my class has a `Map` field and schema validation fails. Why?**

The `Map` type is the cause. Structured outputs constrain Claude's JSON response to a schema, which the Java SDK derives from your class. A field typed as `Map` yields an empty `"properties"` field in that schema, and this triggers a validation error. It falls under the same rule that rejects empty classes: there must be at least one property to put in the schema.

If you know the keys in advance, model them as a class with named `public` fields, which the SDK includes as properties by default:

```java
static class Person {
    public String name;
    public int birthYear;
}
```

Then use that class as the field's type in place of the `Map`.